Theater lighting cues live in a desktop console program, and the developer of a rehearsal assistant needs Claude to see the screen, click cue buttons, enter values and look closely at tiny labels. Her first draft of the request lists four separate hand-made tools, with more to come.

Claude Platform's computer use tool replaces the list with one line. A single `{"type": "computer_toolset_20260801"}` entry in `tools` exposes all 17 member tools of the toolset, among them `screenshot`, `left_click`, `type` and `zoom`. In the Python SDK:

```python
import anthropic

client = anthropic.Anthropic()

response = client.messages.create(
    model="claude-opus-5-6",
    max_tokens=1024,
    tools=[{"type": "computer_toolset_20260801"}],
    messages=[{"role": "user", "content": "Open the cue list for act two."}],
)
```

This request needs no beta header. The members are client tools, so her application still performs each click and keystroke in its own environment.